Shell profiles collect leftovers. An engineer at a solar-panel installer has `ANTHROPIC_API_KEY` exported from a side experiment, and is about to replace the server API key of a self-hosted Claude Managed Agents stack on Docker Compose. The stack uses an extra Compose file for the egress gateway and a custom project name.

Prepare the terminal before running any Compose command:

```bash
unset ANTHROPIC_BASE_URL ANTHROPIC_API_KEY ANTHROPIC_AUTH_TOKEN
export COMPOSE_FILE=docker-compose.yml:docker-compose.egress.yml
export COMPOSE_PROJECT_NAME=<your-project-name>
```

The first line matters because Compose otherwise passes those three values to the server, which then uses them for model calls.

The second applies to stacks with extra Compose files. `COMPOSE_FILE` must list every file, including `docker-compose.yml` and any `docker-compose.override.yml`. The third applies only when the stack has a custom project name. Run the later log and restart commands in this same terminal.